While testing a recipe and meal-planning assistant on Claude Fable 5.2, a developer adds this to his Messages API request:

```json
"thinking": {"type": "adaptive", "block_binding": {"prefix_mismatch_behavior": "drop_block"}}
```

He immediately gets a 400 ending in `block_binding: Extra inputs are not permitted`. His first guess is that the API caught his code editing the conversation history.

The error says nothing about his history. `block_binding` controls preserved thinking, the check that the conversation before a replayed `thinking` block is unchanged, and the field is in beta. Sent without its header, it currently produces exactly this 400, which does not mean the check ran. The fix is to add the header to the same request:

```http
anthropic-beta: thinking-binding-controls-2026-08-01
```

With both the header and the field present, enforcement is on and the response carries the report of any dropped blocks.